# Design note: retention ratings for an agent's tools on the Claude Messages API

This note groups agent features on `/v1/messages` by eligibility for zero data retention (ZDR, meaning Legacy ZDR and the beta EFS ZDR, rated for `api.anthropic.com` only) and for HIPAA readiness. Claude Managed Agents has separate ratings.

**Eligible for both.** Computer use (`computer` toolset or tool) is client-side. Its screenshots and files are captured and stored in your environment, not by Anthropic.

**ZDR only.**

- Browser use (`browser` toolset) is client-side too: Anthropic doesn't run browser actions or retain page content beyond standard API handling. HIPAA readiness doesn't cover it, although requests containing it aren't blocked.
- The advisor tool (`advisor`) returns the advisor model's output in the API response and leaves nothing stored server-side afterward.
- Tool search (`tool_search`) is a server-side tool that searches the request's tool definitions in memory on each call and stores nothing after the response.
- Threshold compaction (`context_management`) passes its results back and forth statelessly through the response.
- Web fetch (`web_fetch`) carries two caveats. Versions from `web_fetch_20260209` on use dynamic filtering, which relies on code execution, and aren't ZDR eligible by default; `"allowed_callers": ["direct"]` on the tool turns filtering off. Website publishers might also retain fetched URLs and request metadata under their own policies.

**Eligible for neither.** Agent Skills (`skills`, or `/v1/skills`) and the MCP connector (`mcp_servers`) keep data under Anthropic's standard policy. MCP tunnels (`/v1/tunnels`), in research preview, are also rated "No" for both.

Where a tool runs doesn't determine its HIPAA rating: computer use and browser use are both client-side, and only computer use is HIPAA eligible.